A request that turns off an organization's key through the Claude API may carry a version string such as `2026-10-21` in a header, and the endpoint does not require it. The header that holds this string is `anthropic-version`. Disable API Key, the beta organization endpoint at `POST /v1/organizations/api_keys/{api_key_id}/disable`, defines it as an optional header of type string.